# How to declare your own scheduled runs with the TypeScript Agent SDK

Suppose your application sends Claude Code the same reporting prompt every night from its own scheduler. Nobody is typing, so you should declare each run. Claude Code then frames the turn to the model as a scheduled task rather than as live input from the user. These steps need TypeScript Agent SDK v0.3.280 or later.

1. Start the session with `CLAUDE_CODE_HOST_SCHEDULED_RUN` set to `1` in `env`. A process started without that variable ignores the declaration.
2. Check that the process environment carries neither `CLAUDECODE` nor `CLAUDE_CODE_CHILD_SESSION`. Either one also makes Claude Code ignore the declaration.
3. Send the run's `SDKUserMessage` without `isSynthetic` and with this `origin`, the field that records where a message came from:

```typescript
origin: {
  kind: "task-notification",
  subkind: "scheduled-trigger",
  fireReason: "scheduled",
}
```

The `scheduled-trigger` value is the one that a cloud scheduled task's stored prompt carries when its schedule, API trigger, GitHub trigger or **Run now** fires. In both cases the model receives the prompt as the session's assigned task, under a different notice from the one that other task notifications get.

`fireReason` states why the notification fired. It is a short lowercase token such as `scheduled`, `manual`, `retry`, `catch_up` or `api`. Anthropic servers fill it in for a cloud scheduled task's deliveries, and your application fills it in for a run that it declares. When neither sent one, the field is absent. Claude Code retains your value only if it consists of 1 to 32 lowercase letters or underscores, so `catch_up` is kept while `Catch-Up` and `retry2` are not.